**Where the Voyage AI key comes from in summary indexing**

Setting the `VOYAGE_API_KEY` environment variable is enough to authenticate the embedding calls, because the variable serves as the fallback whenever the optional `api_key` argument is left as `None`:

```python
if api_key is None:
    api_key = os.getenv("VOYAGE_API_KEY")
self.client = voyageai.Client(api_key=api_key)
```

A key passed explicitly is used instead of the variable. This Python logic sits in the constructor of `SummaryIndexedVectorDB(name, api_key=None)`, the class that embeds chunks with their Claude-written summaries in Anthropic's Claude Cookbook guide to retrieval augmented generation from July 2, 2024.